**I keep guessing at import paths like `anthropic.mcp` for the MCP converters in Python. What's the actual line?**

The module is `anthropic.lib.tools.mcp`. It provides the Anthropic Python SDK's four client-side helpers for the Model Context Protocol (MCP):

```python
from anthropic.lib.tools.mcp import (
    async_mcp_tool,
    mcp_message,
    mcp_resource_to_content,
    mcp_resource_to_file,
)
```

`async_mcp_tool` converts an MCP tool for the SDK's tool runner, and `mcp_message` converts an MCP prompt message to Claude API message format. The two resource helpers differ in output: `mcp_resource_to_content` produces a Claude API content block, and `mcp_resource_to_file` produces a file object for upload. The helpers are included in the `mcp` extra (`pip install "anthropic[mcp]"`), which requires Python 3.10 or later.